**For a Zoom Meeting SDK bot on Windows that joins meetings outside its own account, the ZAK token is the recommended authorization, right?**

ZAK is an available option, but it isn't the one recommended for bots. The Zoom plugin's Windows Meeting SDK reference, in anthropics/knowledge-work-plugins, says that beginning March 2, 2026, apps joining meetings outside their account must be authorized, and it lists three options:

- The App Privilege Token (OBF), `app_privilege_token`, is the one recommended for bots.
- The ZAK token, short for Zoom Access Key, uses `userZAK`.
- The On Behalf Token, `onBehalfToken`, is for specific use cases.

For your bot, the reference's recommendation therefore points to `app_privilege_token`.